**Our Claude Desktop fleet sends all inference to a third-party provider, so I assumed we could block every Anthropic domain at the edge. Correct?**

That assumption misses one host. Claude Desktop requires `downloads.claude.ai` whatever third-party configuration you deploy, so your perimeter firewall has to allow it even when inference goes to your own provider. The exception is devices installed with the offline installer variant, which don't require that host. For every other device, keep `downloads.claude.ai` open along with the remaining hosts your configuration needs, which you can export from the **Egress** section of the app's configuration window.